**Adding a parameter to an existing Go tool**

*I inherited a Go project that uses Claude's tool runner, and I can't find a schema anywhere in the repo. I need the weather tool to accept a temperature unit. Where do I edit?*

Look for the input type of the handler passed to `toolrunner.NewBetaToolFromJSONSchema`. In the Claude Go SDK's tool runner (beta), that type is a struct with `jsonschema:` tags, and the SDK reflects on it to generate the tool's JSON input schema. No hand-written schema is needed, which is why your search came up empty. Add a tagged field to the struct and the generated schema includes it.

```go
type GetWeatherInput struct {
	Location string `json:"location" jsonschema:"required,description=City name"`
	Unit     string `json:"unit,omitempty" jsonschema:"enum=celsius,enum=fahrenheit,description=Temperature unit"`
}
```

The handler can then read the new value as `input.Unit`.